**Skill use while Chat and Cowork unified is on**

Chat and Cowork unified puts Cowork's features inside claude.ai chat. For skill use recorded while members had it turned on, the Claude API's beta Analytics API separates two settings. Cowork sessions are described by `BetaAnalyticsSkillChatCoworkUnifiedSessionsMetrics`, and chat conversations by `BetaAnalyticsSkillChatCoworkUnifiedChatMetrics`. A skill's use across both on one day, with Cowork sessions under `sessions` and chat conversations under `chat`, is given by `BetaAnalyticsSkillChatCoworkUnifiedMetrics`.